**Q: I need to give about thirty colleagues access to a Claude project. Do I really have to add them one by one?**

No, you can paste a list of email addresses. Sharing with users in your organization is available on Claude Team and Enterprise plans, unless your admin has turned off project sharing. The steps are:

1. Open the project you want to share.
2. Click "Share project," to the right of the project name.
3. Add members individually by name or email address, or copy and paste a list of email addresses for bulk sharing.
4. Select a permission level for each member, either "Can view" or "Can edit."
5. Click "Share" to send the invitations.

For thirty people, the pasted list in step 3 is the option built for the job.